At a market research agency, good prompts live in private notes, two teams have written nearly identical how-to documents, and the person who led the Claude launch has moved to another project. Lucia, the chief of staff, cannot say who is responsible now. Long-term success with Claude Enterprise depends on internal ownership and feedback loops.

Anthropic's first recommendation is to designate a program owner for the deployment. The second is to consider forming a lightweight Center of Excellence, a group that curates prompts, Skills and playbooks. Skills are folders of instructions, scripts and resources that Claude loads dynamically to improve performance on specialized tasks. Lucia names an owner right away. The Center of Excellence is something to consider rather than a required step, but it suits her agency, where the scattered prompts and duplicate documents need curating.